The Kubernetes secret `mcp-tunnel`, in the `mcp-tunnel` namespace, holds the certificate authority (CA) certificate for a Helm install of a Claude Enterprise MCP tunnel. The certificate is base64-encoded under the key `ca.crt`. On release 3.0.0 or later, this command decodes it and prints its SHA-256 fingerprint:

```bash
kubectl -n mcp-tunnel get secret mcp-tunnel -o jsonpath='{.data.ca\.crt}' | base64 -d |
  openssl x509 -noout -fingerprint -sha256 | cut -d= -f2 | tr -d : | tr A-F a-f
```

If the install has another install name, substitute it for `mcp-tunnel`. An install with your own server certificate uses a different command, run against the signing CA's `ca.crt` file.